The browser use tool, which lets Claude navigate and act on webpages in a browser your application runs, has a HIPAA status of not eligible. It is not covered under HIPAA readiness. Requests that include the tool are not blocked on that account, so a Messages API call with `browser_toolset_20260801` can succeed while the tool stays outside HIPAA readiness coverage.